A product manager for a hotel concierge app asks her engineer how many API calls a two-part guest question should take when Claude needs two lookups. She is estimating how long guests will wait.

When Claude makes parallel tool calls (several `tool_use` blocks in one assistant turn) and the app returns all the matching `tool_result` blocks together in one user message, Claude can answer in a single follow-up response. The Claude Cookbook's example, published March 5, 2025 and run with `claude-sonnet-5-5`, shows this. The first request produced `get_weather` and `get_time` calls; after both results went back together, the second response read: "In San Francisco, CA it's 12:32 PM. The weather is sunny and 72°F." That is two requests in total. If Claude issues the calls one at a time instead, as can happen on other prompts or models, the app pays for an extra request/response cycle.